A coding agent that has read dozens of files over a long session carries those outputs in its transcript even after they no longer matter. The developer wants them gone but wants the shape of the conversation kept. On the Claude API, the feature for this is context editing, available under beta `context-management-2025-06-27`, which drops outdated tool results and thinking blocks outright. One caution applies to Claude Opus 5.6 and Claude Sonnet 5.6: they are not told before tool results go. Either confirm that they write needed information to memory early enough, or list the tool in `exclude_tools`.